**Worked example: a small law firm fills in the Claude for Legal Company Profile**

Consider a small law firm completing the Company Profile template from Anthropic's claude-for-legal repository. The profile is the description of the organization that the Claude for Legal plugins have in common.

The firm starts with practice setting. The choices are solo/small firm, midsize/large firm, in-house, and government/legal aid/clinic, and it picks the first. Next come its name and its industry, which for a law firm means primary practice areas. For "What we sell / deliver" it can write "N/A, law firm". For size, the template accepts employee count, lawyers or relevant headcount, so the firm gives its number of lawyers.

Under "Geographic and regulatory footprint", the firm lists the jurisdictions it operates in and then names its primary jurisdiction, the place where the bulk of its work happens. The regulators field shows SEC, FTC, ICO, EDPB, ASIC and OAIC as examples only, and the firm includes just the regulators it is actually subject to. If it has no open regulatory matters, it writes none.

The "Risk posture" block has three prompts:

```
**Overall risk appetite:** [Conservative / middle / aggressive]
**What keeps us up at night:** [The thing that would be a very bad day]
**The question leadership always asks:** [or not known yet]
```

The firm selects one of the three appetite levels and describes the event that would make for a very bad day. If it cannot yet identify a question that leadership always asks, the template lets it record that this is not known yet.